**Q: My plugin's skills are mostly reference knowledge, such as how to design APIs or handle errors. My understanding is that one skill per subject is the usual advice for that. Is it?**

Yes. The component-patterns reference in the plugin-structure skill of Anthropic's plugin-dev plugin names this topic-based organization: each skill covers one specific topic. In a Claude Code plugin, that means a directory under `skills/` for each topic, with a `SKILL.md` file inside it. The reference's example includes:

- `skills/api-design/SKILL.md`
- `skills/error-handling/SKILL.md`
- `skills/testing-strategies/SKILL.md`
- `skills/performance-optimization/SKILL.md`

It recommends the pattern for knowledge-based skills, for educational or reference content, and for material with broad applicability. Skills about a particular tool or a complete workflow have their own patterns in the same reference.